**Walkthrough: a licensing agreement under Step 3 of `ip-clause-review`**

Imagine a lawyer handing a licensing agreement to the `ip-clause-review` skill, which is part of the `ip-legal` plugin in Anthropic's claude-for-legal repository. Step 3 is the clause-by-clause review, and it works from a list of eleven clause types.

Four of them deal with ownership: assignment or work-for-hire, ownership of deliverables, improvements and derivatives, and background IP versus foreground IP, meaning pre-existing IP versus newly created IP. Three deal with the grant and the promises behind it: license grants, IP warranties and IP indemnities. The remaining four are the moral rights waiver, open source representations, trademark use, and confidentiality or trade secrets.

At the license grant, the skill directs Claude to scope, exclusivity, territory, field of use, sublicensability, term, termination triggers, and the royalty or fee structure. At the IP warranties, the points are non-infringement of third-party rights, authority to grant, and original work. At the IP indemnity, they are scope, cap, procedure and exclusions, with user modifications, combinations and unauthorized use named as the exclusions to look for.

Assume the review turns up two lesser points. The first is a survival period shorter than standard. On the skill's scale this is 🟡 Medium, the level it also assigns to cosmetic but imprecise language, and the advice is to push in the first round and accept it if it's the last open item. The second is a stylistic deviation that leaves the IP allocation unchanged. That is 🟢 Low, for which the instruction is "Note it, don't spend capital." Both findings go into a memo that is a draft for the lawyer to review, verify and decide on.